A call center supervisor must show whether her team met its answer-time goal. Her director also wants six key performance indicators (KPIs) visible together on one page.

For the first need, the data-visualization skill in the `data` plugin of Anthropic's knowledge-work-plugins repository classes the relationship as performance versus target and recommends a bullet chart. A gauge is listed as an alternative, with the limit that it suits a single KPI only, so it could serve for answer time alone.

The director's request is a case of multiple KPIs at once. Here the skill's best choice is small multiples, meaning a grid of small plots side by side, and its alternative is a dashboard with separate charts.